API key authentication for Claude in Microsoft Foundry works by attaching your Foundry key to each request. In direct HTTP calls, use either of these headers:

```
api-key: <your key>
x-api-key: <your key>
```

With an Anthropic SDK, you hand the key to the client instead. Never commit the key to version control and never share it publicly, since anyone who has it can call Claude through your Foundry resource.